SEP-2133, the Model Context Protocol (MCP) proposal titled "Extensions", requires an Extensions Track SEP to have at least one reference implementation in an official SDK before review. SEP-2640, the Skills Extension, falls under this rule because its type is Extensions Track. Created on 2026-04-23 and now at Final status, SEP-2640 defines how Agent Skills, directories of workflow instructions with a `SKILL.md` file, are served over MCP. Its text is preserved as a historical record, so the current MCP specification holds the authoritative requirements.